Translating a 900-page product catalog is a job that a kitchenware wholesaler hands to an agent and expects to run unattended all weekend. The developer wants to know whether it will get to the end with nobody touching it.

With Claude Managed Agents on Claude Platform on AWS, a session can run autonomously, without any user events, for up to 6 hours. After 6 hours it requires reauthentication before it continues. This is a difference from first-party Claude Managed Agents, so a weekend job designed there needs an extra step after moving to AWS.

Reauthenticating takes one action, which is sending any user-role event to the session. The developer's application should be ready to send such an event when a session reaches the 6-hour mark, so that work on the remaining catalog pages can continue.